Confirming that a case's deadlines are accurate and owned is the first job of a law student who takes over a clinic case. The student works from a table listing due date, type, description and notes, drawn from `deadlines.yaml`. A tight deadline carries this note:

```
URGENT — due within [N] days of semester start
```

The table appears under Pending deadlines in the handoff memo that the `/semester-handoff` skill generates, in the legal-clinic plugin of Anthropic's anthropics/claude-for-legal repository.